Eulerian Marketing Platform is an MCP integration listed on the Claude marketplace at claude.com/marketplace/plugins/eulerian-marketing-platform. It links Claude directly to a user's Eulerian Technologies account. Once connected, the user can ask about Eulerian data in plain English, covering analytics, multi-touch attribution, audience segments and campaign activation. Its listing describes this as conversational access to the full suite of Eulerian's marketing analytics, attribution and activation tools.